**Pull request description: add an activity feed for local sessions**

*Summary.* This change adds a job that reads `GET /v1/compliance/apps/sessions/local` in the Compliance API (Claude Enterprise only) and reports which local sessions, meaning Claude conversations on users' machines, were active since the previous run.

*Filter choice.* A `created_at` filter bounds sessions by first activity, so it would miss an older conversation that someone resumed. The job sends `updated_at.gte` instead, which matches sessions whose last inference call (a Claude API call made by the client) falls at or after the given time. This filter can be combined with the `created_at` filters and leaves ordering and pagination unchanged.

*Ordering.* Results are still sorted newest first by `created_at`, not by `updated_at`, with ties resolved in a fixed server-side order. The job therefore reads all pages.

*Paging.* We request `limit=500`, the maximum (the default is 100). The loop copies `next_page` into the `page` query parameter and exits when `next_page` is `null`. The response carries no `has_more`, and backward paging is unavailable.

*Parsing.* Entries in `data` look like this:

```json
{
  "type": "compliance_local_session",
  "id": "clls_01HyLqMnOpQrStUvWxYzAbCd",
  "organization_uuid": "9a1e0000-0000-0000-0000-000000000000",
  "workspace_id": null,
  "user": {
    "id": "user_01HqRsTuVwXyZaBcDeFgHiJk",
    "email_address": null
  },
  "product_surface": "claude_code",
  "created_at": "2026-07-08T09:15:43Z",
  "updated_at": "2026-07-08T09:52:10Z",
  "tags": {}
}
```

The parser tolerates `null` in `workspace_id` and `user.email_address`. It also accepts `tags` either empty or populated, as in `{"cost_code": "CC-4410"}`.

*Note for testers.* New sessions and messages show up after a short processing delay, typically within minutes. If the conversation you just opened is not listed yet, that alone does not mean it went uncaptured.